OffDeal, an AI-native investment bank that uses an agent built on the Claude Agent SDK, was focused on sell-side M&A (mergers and acquisitions), helping founder-led businesses sell their companies, when Anthropic wrote its case study of the firm. According to that case study, OffDeal planned to expand by adding buy-side advisory, capital raises and debt origination as it worked toward becoming a full-service investment bank.